A program officer at a foundation wants to fund groups that help court staff in developing countries work faster, and she is looking for one that builds its own technology. Adalat AI fits that description. It is a legal-tech nonprofit based in India that builds justice technology for courts across India and the Global South. For judges and court staff, it provides real-time multilingual speech-to-text, which turns spoken words into written text as they are said, and AI-powered translation. Both of these run on Adalat's own models. If she wants to know who leads the organization, Anthropic's case study on Adalat AI names two co-founders: Utkarsh Saxena, the CEO, and Arghya Bhattacharya, the CTO.